**Marking TypeScript agent telemetry with the requesting user and tenant**

When a TypeScript server answers many users through the Claude Agent SDK, each request's OpenTelemetry data can carry that user's ID and tenant ID. Both come from the framework's incoming `request` object and pass through `encodeURIComponent`, because the attribute string reserves commas, spaces, and equals signs. The encoded string is assigned to `OTEL_RESOURCE_ATTRIBUTES` in `options.env`, alongside the exporter settings. Keep `...process.env` in that object, as TypeScript's `env` does not merge with inherited variables.

```typescript
const attrs = `enduser.id=${encodeURIComponent(request.userId)},tenant.id=${encodeURIComponent(request.tenantId)}`;

const options = {
  env: {
    ...process.env,
    // exporter settings also go here
    OTEL_RESOURCE_ATTRIBUTES: attrs,
  },
};
```